The causes table in a Claude API preserved-thinking report describes each history edit that invalidates thinking on models like Claude Mythos 5.1 and Claude Haiku 5.5. Four details identify a cause: its `pattern`, the site in the code where the edit happens, whether the edit is deliberate, and how many turns of reasoning it costs. Rows are ranked by reasoning lost, so the edit that discards the most reasoning sits at the top.